**Giving each member of a fixed Claude agent team a role**

One lead and two helpers need different roles even though all three run the same loop. The Claude Cookbook's async multi-agent recipe of June 8, 2026 (Anthropic Python SDK, `asyncio`) puts each role in the agent's first user message: the lead introduces itself and later summarizes the team, `helper1` plays a backend engineer named Ada, and `helper2` plays a designer named Bo. These persona strings live in a dict called `TASKS`, looked up by agent name when the loop function `run_agent` is called with the shared message hub. The lead's call looks like this:

```python
run_agent(
    hub,
    "lead",
    system=TEAM_SYSTEM.format(name="lead", peers=names[1:]),
    first_user_turn=TASKS["lead"],
)
```

`TEAM_SYSTEM` is the system prompt template, and `names` is `list(TASKS)`.